**`custom_id` links each Message Batch result to its request (Rust)**

`custom_id` is the identifier that Rust code chooses for each request it places in a Claude Message Batch. The Anthropic Rust SDK accepts it on `BatchCreateRequest::builder().custom_id(id)` and returns it on every result line as `line.custom_id`. It matters because results arrive in any order, so a line's position says nothing reliable about which request it answers.

```rust
let request = BatchCreateRequest::builder().custom_id("request-2").params(params).build();

// when reading results
while let Some(line) = results.try_next().await? {
    let id = line.custom_id;
    println!("result for {id}");
}
```